**Five mistaken beliefs about Claude Managed Agents, corrected**

Each statement below is false for Claude Managed Agents (beta). An agent is a stored configuration, and a session is a run of Claude under that configuration.

**"Every session needs a freshly created agent."** An agent is made one time. Each new session points to it by ID, and because agents are versioned, they are easier to manage over many sessions.

**"The task description goes in the system prompt."** The `system` field is for behavior and persona. The job itself should arrive in user messages, which are distinct from the system prompt.

**"Trying another model for one run means editing the agent."** A single session can override `model`, `system`, `tools`, `mcp_servers` or `skills`, and the agent stays as it was. One detail matters: overriding `model` swaps out the entire `model` object, so the `effort` stored on the agent is not carried over. Put `effort` inside the override, as in `{"id": "claude-opus-5-6", "effort": "high"}`, when the session needs a specific level.

**"The pre-built toolset has no permission policy until I write one."** The toolset `agent_toolset_20260401`, which covers writing code, reading files, searching the web and more, comes with a default. Its `default_config` holds the permission policy `{"type": "always_allow"}`, and that policy is in force unless you configure one.

**"Transcripts vanish when a session ends."** Sessions are stateful resources whose transcripts persist until you delete them. Claude Managed Agents is also ineligible for zero data retention (ZDR), apart from self-hosted Managed Agents under Legacy ZDR.